The Go SDK tool runner for the Claude API (beta) handles history differently from the runners in the other SDKs. A tool runner loops over Messages API requests, executes tools and records each turn. The Go version always appends the assistant message and the tool results, with no condition attached. Modifying `runner.Params`, the public field that holds its request parameters, affects the next request but does not suppress the append. After a statement such as `runner.Params.MaxTokens = 2048`, the turn is still added to the conversation.